**Server requests in the MCP Inspector TUI**

The MCP Inspector TUI, the terminal interface of the Model Context Protocol Inspector, advertises the `sampling` capability together with both elicitation modes, `form` and `url`. A connected server can therefore send it sampling requests (`sampling/createMessage`), form elicitations and URL elicitations. When such a request arrives while a call is in flight, the TUI opens a full-screen dialog for it. Requests are presented one at a time.

```bash
npx @modelcontextprotocol/inspector --tui node build/index.js
```